**Runbook: draining self-hosted Managed Agents workers before host maintenance**

Use these steps when you patch or restart machines that run self-hosted workers for Claude Managed Agents (beta, header `managed-agents-2026-04-01`). A worker is the process on your infrastructure that claims work items for sessions and runs their tool calls. This runbook assumes the `ant` CLI worker running in Docker on long-lived hosts.

1. **Skip the signal wiring.** The `ant` CLI reacts to SIGTERM and SIGINT with no configuration. On either signal it cancels the tool call in flight, posts an error result for that call, and sets the work item to `stopped`.

2. **Check the container's stop limit.** Docker's default is to follow the stop signal with SIGKILL after 10 seconds. Start workers with a longer limit:

   ```bash
   docker run --stop-timeout 60 <your-worker-image>
   ```

   A Python worker needs `--stop-timeout 210` instead. Under an orchestrator, set the termination grace period to the matching number of seconds.

3. **Send SIGTERM and wait.** The worker uses this time to end the current tool call and to upload changed files to any memory store attached to the session. Do not hard-kill it early: a killed process performs no teardown, and memory edits that had not yet synced are gone.

4. **Clean up after any kill.** If a worker died before its teardown ran, its store directory remains under `/mnt/memory/`. Because these hosts outlive a single session, delete that directory before another session attaches the same store.

Step 4 does not apply to sandboxes that serve one session and are then discarded, since nothing is left for a later session to find.